Priya writes ads for a small running-shoe brand and has used the same three messages for months. She knows which rival brands she loses sales to and wants to see what they are advertising, partly to find a fresh angle of her own.

The `competitor-ads-scan` skill in the PaidSync plugin, available in the Claude marketplace, is built for this request. It is for use when someone asks what competitors are running, asks for competitor ads or Ad Library research, or wants new ad angles. The skill reads the ads of named competitors in Meta's Ad Library and groups their themes. Because it works from named competitors, Priya gives Claude the names of the rival brands and asks what they are running.